Signing out or switching browsers is the reason to hold on to a personal copy of a two-line summary, even though it is saved inside the lesson itself. The summary records the work AI should help with and the work the scientist will keep, and it is written after reading Claude's advice. It matters later, when experiments are chosen. This step belongs to "Come up with starting use cases for AI" in the Claude Academy course AI Fluency for Scientists (beta).